**Could something the agent read five steps ago sway whether a later call gets through `auto`?**

Yes. Under the `auto` permission policy in Claude Managed Agents (beta), the server can read earlier tool results, and text in one of them can influence how it evaluates a later call.

The policy exists for a practical reason: no person can approve every call in a long run, so the server checks each one instead and allows it, denies it, or pauses it for approval. That check is not a human checkpoint. If someone on your team must review a tool's calls before they run, set that tool's `permission_policy` to `always_ask`, which holds every call for your approval.